A team that wants to build a spreadsheet jointly with Claude has a dedicated artifact type for the job. People and Claude can organize data collaboratively, write new formulas and edit existing ones, and work across multiple tabs. Anthropic introduced this in its article "More ways to work with Claude: Sheets, Whiteboards, and Interactive Connectors" under the name Claude Sheets.